**Sketch MCP server: replacing placeholders**

Sketch's MCP server allows users to have Claude swap the placeholders in a design for data. The Sketch listing on the Claude marketplace states two options in its own words: "Replace placeholders with lifelike data, or even pull from real data sets". The first option uses realistic-looking content, and the second draws on actual data. The server runs locally as part of the Sketch Mac app.